A user can describe an agent, review its proposed config and settle its environment on Claude Managed Agents without handing over a single token. The request for authentication is held back until the idea has become a runnable session, that is, a run of the agent that is ready to start. Onboarding through `/claude-api managed-agents-onboard` works this way, and so does the Console quickstart. Their common philosophy is called "value before credentials."